Knowing why similar deals were won is only part of call preparation; a rep also needs things to say. After Claude has analyzed comparable opportunities in the CRM, the rep can continue the conversation and request a specific number of points, five or six for example, built on what succeeded in those wins. Asking for natural, spoken phrasing in place of a formal script shapes the result into talking points that sound like the rep.